**Calls that the client-side middleware does and doesn't handle**

The client-side middleware for fallback on the Claude API handles only calls to the beta Messages methods. A call made any other way is outside its reach and can return a refusal with no retry on another model. Fallback also gets skipped when some other part of the system sends the request without it. Retry handlers, background workers, and subagents are the usual places to check when a refusal comes back even though fallback is set up.